**When `true` beats `false` for local sessions and saved SSH passwords**

Writing `false` in one source doesn't bring back local sessions or saved SSH passwords in Claude Desktop v3.1623.0 or later if the other source says `true`. A `true` counts whether it sits on the computer or in server-managed settings that Desktop has already fetched, and the only way to undo it is to delete it everywhere it appears. Because Desktop sometimes has just one source, administrators put the JSON boolean `true` on every computer as well as in server-managed settings. The keys are `disableDesktopLocalSessions` for local sessions and `disableSshSavedPasswords` for passwords.